**Why a command list can look stale in older TypeScript Agent SDK versions**

If commands added during a session never show up when a Claude Agent SDK app asks for the list, check the SDK version. Releases before v0.3.216 answer with what was captured at initialization, regardless of later changes. Starting with v0.3.216, the answer follows the most recent push and matches the `commands` array of the last `SDKCommandsChangedMessage`, the system message that announces a changed command set. The method with this version-dependent behavior is `supportedCommands()`.